**Q: We already throttle how fast clients can start tasks on our MCP server. That covers rate limiting, yes?**

It covers one of four areas. The Model Context Protocol's Tasks proposal, SEP-1686 (created 2025-10-20), says receivers, the side that executes tasks, SHOULD implement rate limiting on:

1. Task creation, to prevent resource exhaustion.
2. Task status polling, to prevent denial of service.
3. Task result retrieval attempts.
4. Task listing requests, to prevent denial of service.

Besides creation, then, your throttling should reach status checks through `tasks/get`, result fetches through `tasks/result` and listings through `tasks/list`.

This guidance belongs to the experimental design recorded for the `2025-11-25` specification. The draft specification moves tasks into the `io.modelcontextprotocol/tasks` extension (SEP-2663).